**Seats are only counted once someone accepts, right?**

*I'd like to invite next month's hires to Claude Enterprise now, since it costs us no capacity until they join.*

That depends on your plan, and for plans with a finite seat pool the assumption is wrong. There, an unaccepted invite, which has the status `pending`, holds a seat. Ten early invites tie up ten seats even though nobody has joined. A held seat is freed when you withdraw the invite or when the invite expires. Withdrawing through the Admin API needs an Enterprise Admin API key with the `write:members` scope.

On Claude Enterprise plans without a seat pool, invites consume nothing, so sending them early uses no capacity.